**Q: Which Zoom meeting archiving calls have nothing but an admin-level scope?**

Three of them, going by the granular OAuth scopes reference that ships with the partner-built Zoom plugin in Anthropic's knowledge-work-plugins repository. Each is listed with a single scope ending in `:admin`:

- Get archived file statistics: `archiving:read:archived_file_statistics:admin`
- Delete a meeting's archived files: `archiving:delete:archived_files:admin`
- Get a meeting's archive token for local archiving: `meeting:read:local_archiving_token:admin`

The third one is easy to misremember. It sits in the Archiving table under Zoom Meeting, yet its name starts with the `meeting` prefix, whereas the other two start with `archiving`.